**A stream listener that waits in vain after archiving**

A listener that archives a Claude Managed Agents session (beta) and then stays on the event stream for closing events won't receive them. The end of a dynamic workflow run, and the end of any phase still open in it, are not streamed after the archive. Switch from streaming to listing the session's events, where you can read `workflow_run.status_ended` and the open phase's `phase_ended`.